# Sample reply to a manager asking why project and chat numbers fell

*Use this template when a report built on the Claude Enterprise Analytics API shows a decline that may come from usage changing category.*

Hi Dana,

The chart you sent reads only `/v1/organizations/analytics/apps/chat/projects`, which covers classic projects. A classic project bundles chats and has an ID beginning with `claude_proj_`. Some teams have moved to the new projects experience, where a project is one ongoing conversation in which Claude coordinates related work and opens a thread for each task. Those projects have `chan_` IDs and are reported at `/v1/organizations/analytics/projects`. Their usage is not part of the classic figures, so the classic line can sink as people switch. I am adding the second endpoint, since full coverage takes both.

The combined project list needs a caveat. No ID appears on both endpoints, yet one team's project can. An upgrade archives the classic project, leaves its chats there, and creates a new project with its own `chan_` ID. The two entries have no field connecting them, so adding the row counts can count an upgraded project twice.

The chat line has a similar explanation. Chat and Cowork unified brings Cowork's features into claude.ai chat. When a person starts using it, their usage shifts from the chat and Cowork figures to the unified figures, and their earlier days remain under chat or Cowork. That shift does not alter total token usage, total cost, or the overall active user counts, so those are the figures to check for a real decline. Our cost report is filtered by product and was omitting this usage, so I have added `chat_cowork_unified` to its `products[]` list.